**Summarizing a family-history chat fails long after the archive search ended**

A genealogy app on the Claude Messages API searches parish archives with an async tool, whose call can keep running while the conversation continues. Hours later, the developer tries to condense the long chat by setting the `compaction` parameter, and the API returns a 400 error although nothing is running.

Compaction on demand isn't available with async tools. Once `messages` holds a running result (sent while a call is in progress) or a late result (delivered afterward), any request that sets `compaction` fails, even after every call has ended.

Compaction at a token threshold is supported. It uses the `compact_20260112` edit, which is separate from the `compaction` parameter. With it, the app keeps the messages before a `compaction` block if a call was still running at that block, and keeps them even after the call ends.